Agent plugins in Claude for Financial Services (GitHub repository `anthropics/financial-services`) are each named for the workflow they run. Every one is self-contained: it bundles the skills it uses, so installing the agent is all that is needed. The README describes the agents as starting points and advises installing those that match a firm's work, then tuning the prompts, skills and connectors to how that firm does it.